**Q: I'm new to electronics. I assumed you could pick a chip, drop it on a board and it would run by itself. Is that wrong?**

For a typical chip, that is wrong. As Anthropic's December 12, 2025 article on its work with Diode Computers explains, a typical chip might require up to a dozen ancillary parts, such as resistors, capacitors and inductors. A designer who wants to use a certain chip relies on hundreds of pages of documentation to understand which components it needs to be operational, and well-structured information on how to wire those parts up can be sparse. Working this out is called building a reference design, and the article describes it as an important task for electrical engineers.